**If I define the schema as a map in Go, I'm stuck with untyped maps on the way back from Claude too, right?**

You aren't. With structured outputs in the Claude Go SDK, the response JSON is text in a content block, and you can unmarshal it into your own struct even though the schema was a raw map. Give the struct `json` tags that match the schema's property names, range over `message.Content`, and use a type switch on `block.AsAny()` to find the `anthropic.TextBlock`:

```go
type ContactInfo struct {
	Name          string `json:"name"`
	DemoRequested bool   `json:"demo_requested"`
}

for _, block := range message.Content {
	switch variant := block.AsAny().(type) {
	case anthropic.TextBlock:
		var contact ContactInfo
		json.Unmarshal([]byte(variant.Text), &contact)
		fmt.Printf("%#v\n", contact)
	}
}
```

`message` is the value returned by `client.Messages.New`.